An education reporter is writing about AI tutors and wants to know whether any university is testing if such software improves learning.

Anthropic's case study on StudyFetch, a learning platform built on Claude, names one. At the time of the case study, StudyFetch was expanding its research initiatives through collaborations with institutions like Emory University. Emory was piloting StudyFetch's software in order to quantify and validate AI's impact on learning outcomes. The reporter should describe this as a pilot that was under way, because the case study reports no findings from it. Emory University is given as an example of the collaborating institutions and is the only one named.